**If I set `expires_in_seconds` on an upload to Claude's Files API, the data is permanently wiped the moment it expires, correct?**

Not quite. Expiration is a lifecycle feature and shouldn't be treated as a guaranteed-deletion control. At `expires_at`, the timestamp computed from your `expires_in_seconds` value, the file's content stops being retrievable through the API and no longer counts against your storage quota.

The underlying content, however, may be retained for a limited period after that for safety review before it is permanently deleted. The file's metadata also stays visible for up to 30 days past expiration.

When you want a file deleted ahead of its scheduled expiration, call `DELETE /v1/files/{file_id}`.